Limited labeled training data is a key indicator for choosing Claude over traditional machine learning (ML) when classifying support tickets. Labeled data means tickets already tagged with the right category. Traditional ML processes call for massive datasets of this kind. Because Claude is pre-trained, a few dozen labeled examples are enough for it to classify tickets effectively, and that significantly cuts both the time and the cost of data preparation.